Months ago, Marisol, an Owner in a Claude for Government organization, made a key so that a monitoring tool could collect audit events. Now a budget analyst asks whether that same key could also pull spending numbers, and Marisol searches for a way to edit it.

She won't find one. An admin API key is a read-only credential for scripts, and its reach is fixed at creation under **This key can read**. The choices are **Compliance activity feed**, for the Compliance API, **Usage and cost reports**, for the Analytics API, or the two together. Afterward the selection can't be changed.

To serve the analyst, Marisol creates a new key in the organization admin portal at **Settings > Admin API keys** and selects **Usage and cost reports**, which requires the **Analytics API** setting to be on. If one tool needs both kinds of data, she selects both.